**Q: My `sk-ant-api03-...` key works fine for Claude. Why not for `/v1/compliance/*`?**

That prefix marks a regular Claude API key, which authenticates calls to Claude models on the Claude API. It doesn't authenticate Compliance API requests, meaning anything under `/v1/compliance/*`. Those endpoints take one of two other key types, and the prefixes tell them apart:

| Key type | Format | Works with the Compliance API? |
| --- | --- | --- |
| Claude API key | `sk-ant-api03-...` | No |
| Compliance Access Key | `sk-ant-api01-...` | Yes |
| Admin API key | `sk-ant-admin01-...` | Yes |

Check the prefix carefully, since `api01` and `api03` differ by one character. Replace your key with a Compliance Access Key or an Admin API key.